**A key of its own, and a way out through the API**

Picture code in a self-hosted Claude Managed Agents (beta) sandbox that holds its own Developer API key. It calls `api.anthropic.com`, then uses a feature that contacts other servers, such as the MCP connector, and data leaves. The remedy has two parts: place a proxy outside each sandbox that passes along only that session's calls, and shut all other routes to the API. Host limits alone do not prevent it, since the `cma-sandboxes` Helm chart governs reachable hosts and not the data sent to them.